**Parallelism and artifact isolation in a pitch-deck agent**

Parallelism and artifact isolation are the main reasons given for breaking pitch-deck production into separate leaf workers, each covering one piece of the task. Untrusted input is a lesser concern in this design, since CapIQ and Daloopa supply the data through their Model Context Protocol (MCP) connectors. That rationale is stated in the README of the Pitch Agent managed-agent template, in Anthropic's GitHub repository anthropics/financial-services, which calls the arrangement a "task-decomposition split."